**Making `ant` commands go through Google Cloud**

Exporting `GOOGLE_CLOUD_PROJECT` won't make the `ant` CLI use Claude Models on Google Cloud (Anthropic managed), and adding a base URL doesn't change that. At least one of three settings must be present: the project, the workspace ID or the location. On the command line, these are `--google-cloud-project`, `--google-cloud-workspace-id` and `--google-cloud-location`. A fourth flag, `--google-cloud-base-url`, overrides the base URL but cannot select the offering by itself.